The Design systems template, found under Organization settings > Artifacts, controls whether Design system appears in Claude's + menu on Team and Enterprise plans. Owners control it, and on Enterprise it starts switched off. If the menu entry is missing, an owner turns the template on. On Enterprise there is a second possibility: an owner may have limited design systems to some groups. Design systems are in beta on Pro, Max, Ultra, Team and Enterprise, and the Free plan does not include them at all.